# Decision guide: Zoom classic scopes for SIP, SMS and SCIM2

An OAuth scope names a permission that a Zoom app requests. This guide follows the classic scopes reference in the oauth skill of the Zoom plugin for Claude, found at `partner-built/zoom-plugin` in the `anthropics/knowledge-work-plugins` repository.

**The app only lists SIP phones.** Choose `sip_phone:read:admin`, which views all users' SIP phone information. List SIP phones is its sole API.

**The app enables, updates or deletes SIP phones.** Choose `sip_phone:write:admin`. The reference does not list List SIP phones under this scope, so an app that also lists phones finds that API under `sip_phone:read:admin`.

**The SIP phones belong to a sub account.** Choose `sip_phone:master`, which covers listing, enabling, updating and deleting.

**The app works with a sub account's SIP trunks.** Choose `sip_trunk:master`. It lists, assigns and deletes SIP trunks, and it gets and assigns SIP trunk configuration. Its number APIs are Assign numbers, List SIP trunk numbers and Delete all numbers. Internal numbers can be added, listed, updated and deleted, while internal call-out countries can be added, listed and deleted.

**The app sends a text message.** Choose `contact_center_sms:write:admin` from the SMS category. Send an SMS is the one API associated with it.

**The app manages users and groups through SCIM2.** Choose `scim2`, described as "Call Zoom SCIM2 API". Users and groups both have create, get, list, update and delete APIs. Deactivation is listed for users only, as Deactivate a user.